**Q: I'm new to testing Agent Skills. Where do I save my test cases, and is there a format I should follow?**

Save them in `evals/evals.json` inside your skill directory. The file holds a top-level `skill_name` and an `evals` array. Every entry in that array is one test case, with an `id`, the `prompt` a user would type, an `expected_output` describing success in plain language, and `files` listing input files:

```json
{
  "skill_name": "csv-analyzer",
  "evals": [
    {
      "id": 1,
      "prompt": "I have a CSV of monthly sales data in data/sales_2025.csv. Can you find the top 3 months by revenue and make a bar chart?",
      "expected_output": "A bar chart image showing the top 3 months by revenue, with labeled axes and values.",
      "files": ["evals/files/sales_2025.csv"]
    }
  ]
}
```

Additional test cases go into the same `evals` array.